An operations analyst at a logistics company has been noting connector requests in a spreadsheet by hand. He wants to fill it automatically and must decide on the columns.

He can take them from the Claude API's List Connector Request Requesters endpoint (`GET /v1/organizations/connector_requests/{directory_connector_id}/requesters`). Each entry in the response's `data` array describes one request through eight fields: `actor`, `created_at`, `directory_connector_id`, `resolution_id`, `resolved_at`, `resolved_by`, `status` and `type`. They cover who asked and when, for which connector, and which decision answered, when and by whom. A member who asked again after a decision gets a separate entry, so a row is a request, not a person. Only current members' requests appear.

Calls need the header `anthropic-beta: ce-connectors-2026-09-16`. The Connectors API is in beta, for Claude Enterprise organizations only, and excludes Claude Platform (Claude Console) organizations and organizations with HIPAA readiness enabled.